**Reviewer says we "forgot" Verification Portal links. Did we?**

*Our app attributes Claude API requests to user profiles but never creates enrollment links. A teammate called that a gap.*

Probably not. An enrollment link lets an end customer connect their user profile to their Anthropic organization so that an Anthropic program can apply through your platform. If no customer of yours needs such a program, leave it out. The same goes if link creation isn't enabled for your organization.

One case deserves a check: Anthropic may have told you that your end customers apply for zero data retention (ZDR) from this link. ZDR comes with conditions of its own and a status field of its own, so handle those separately.